**Plugins generated by a local tool in Claude Code**

Some plugins are produced by software on the user's own machine; an IDE, for example, may render a plugin that matches whichever toolchain the user picked. Claude Code can follow such output as it changes, with no reinstall, by running a command at install, at update, and once in each session. A marketplace maintainer gets this behavior by giving the plugin's `marketplace.json` entry a `command` plugin source.